Automating all grunt work one pain point at a time, with the product tailored to each firm's specific needs, is how one company says it is "fundamentally changing how power users work in Excel." The words belong to Philip Borge, CEO and co-founder of Crunched, an AI Excel analyst built on Claude for investment banking, private equity and consulting. He made the statement in Anthropic's case study on Crunched.